**Turning internal systems into tools an agent can call**

Internal databases, private APIs, knowledge bases and ticketing systems can serve as callable tools for Claude Managed Agents while staying off the public internet. The agents reach them through Model Context Protocol (MCP) servers running inside the organization's private network. The feature that provides this link is called MCP tunnels, which Anthropic introduced as a request-access research preview on May 19, 2026.